**Vacuous tests in the Anthropic Ruby SDK**

Most of a lookup table in the Anthropic Ruby SDK was once deleted without any failure, because the inputs of the test meant to cover it went down a default path. A similar trap is the missing caret in pattern matching: `actual => expected` only binds a variable, whereas `assert_pattern { actual => ^expected }` performs a comparison. The repository's CLAUDE.md raises both warnings alongside its rule for behaviour changes, which need a test that is red beforehand and green afterwards and that includes the beta twin wherever the code is shared.